The ap-processor skill in Anthropic's Small Business plugin matches the vendor name printed on a bill to the vendor's record in the ledger, and it does so before coding the bill. It allows for common noise in names, such as different capitalization, a suffix like "CO" or an appended number. The skill's example is that `ACME SUPPLY CO`, `Acme Supply` and `ACME SUPPLY #4412` are usually one vendor.